Scores for a trivia-game answer checker on the Claude API look odd. "Paris" and "paris " count as different answers, and crashed runs are indistinguishable from wrong ones in the results file. The developer reviewing it assumes that the whole test setup needs a rewrite.

Probably not. In an eval audit (a soundness check on the cases, harness and grader), some findings are fixed by a small change. Examples include:

- adding a `status` field
- pinning a seed
- normalising before comparing
- randomising A/B
- re-drawing the train/test split

Two of these fit the trivia checker. Normalising both strings before the comparison handles the case and whitespace mismatch. A `status` field on each result row lets a crash be recorded separately from a wrong answer. Anthropic's eval health checklist advises offering to fix and not only flagging: where the finding is a small change like these, the auditor makes it.